Whether an organization's Claude Code requests end up at Anthropic's API or at a cloud provider, it can still keep the provider key server-side, attribute usage by developer or team, enforce budgets and rate limits, and log every model request. These four benefits come from routing Claude Code through an LLM gateway, and the choice of upstream doesn't affect them. Only the fifth benefit, provider switching, falls outside that rule, and doing it without touching developer machines additionally needs one Anthropic-format endpoint on the gateway.